**No Claude Opus 5.6 column in the cost estimate**

*Anthropic recommends Claude Opus 5.6 for legal summaries, yet its cost table lists Claude Opus 5.5. Typo?*

It isn't a typo. Anthropic's legal summarization guide has no separate estimate for Claude Opus 5.6 and tells you to treat the Claude Opus 5.5 figures as a guide. The substitution works on price, because both models cost $4.00 USD per million input tokens and $20.00 USD per million output tokens. It is looser on volume: token counts can differ between the two models, so the same job may add up to a different total. For a number specific to Claude Opus 5.6, summarize a few of your documents with it and price the token counts from those responses.